Problem Awareness, Platform Awareness, and Task Delegation appear together in one learning objective of "AI Fluency: Framework and foundations," the open online course about AI collaboration on Claude Academy. Learners use the three to reach strategic decisions in their work with AI. The competency they belong to is Delegation, the first D listed in the course's 4D framework of Delegation, Description, Discernment, and Diligence.